`ownAPIPortPolicy`, set to `true` under `egressGateway` in `cma-server-values.yaml`, preserves your own control of API port 8400 when you install the egress gateway for self-hosted Claude Managed Agents on Kubernetes.

```yaml
egressGateway:
  ownAPIPortPolicy: true
```

Your policies then have to admit three groups on 8400: your clients or load balancer, the sandboxes and dispatcher in the `cma` namespace, and pods in the `cma-server` namespace labeled `anthropic.com/role: environment`. Handle metrics yourself as well: allow a Prometheus scraper on port 9464 in your policies rather than setting `server.telemetry.prometheus.scraper.namespace`.